**Microsoft Purview sensitivity labels on Claude Enterprise plans**

Microsoft Purview sensitivity labels, which Microsoft 365 files and email can carry, can now be used to limit what Claude reads. An organization picks the labels, and Claude won't read the content of Microsoft 365 files and email that carry them. Anthropic states that this works on a best-effort basis. The feature is a public beta that is rolling out on Claude Enterprise plans.